# Before and after: reordering a match in the Anthropic Rust SDK

A command-line tool prints a hint when a Claude API call fails. Its first version gave the same hint for every response error:

```rust
match err {
    CallError::Api(_) => "request failed",
    CallError::Api(error) if error.is_server_error() => "server side",
    _ => "network",
}
```

Rust tries arms from the top and stops at the first match. An unguarded `CallError::Api` arm accepts every error response, so the 5xx arm beneath it never ran. The repaired version runs from narrow to wide:

```rust
match err {
    CallError::Api(error) if error.kind() == ApiErrorKind::RateLimit => "429",
    CallError::Api(error) if error.is_client_error() => "another 4xx",
    CallError::Api(error) if error.is_server_error() => "a 5xx",
    CallError::Api(_) => "another error response",
    CallError::Timeout(_) => "the SDK stopped waiting",
    CallError::Connection(_) => "could not connect",
    _ => "unclassified",
}
```

Three details matter when extending it.

1. `is_server_error()` is true for every 5xx, including 500, 504 and 529. A separate hint for 504 or 529 belongs above that arm. The class-based counterparts are `InternalServerException` in Java and PHP and `InternalServerError` in Ruby, which follow the same ordering rule.
2. Some statuses have no `ApiErrorKind` variant. For those, the guard compares `error.status()`. Java compares `statusCode()` on `AnthropicServiceException` for a status without a class, such as 402, while PHP and Ruby compare `status` on `APIStatusException` and `APIStatusError`.
3. `CallError` describes a call that failed. A stream that breaks after it has started returns `StreamError`, whose arms are `Event`, `Timeout` and `Connection`, and it needs a match of its own. Both types sit in the root of the `anthropic` crate.